A mobile app producer's release depends on what the phone stores currently allow for purchases inside an app. She asks counsel whether an AI assistant's recollection of those rules is good enough.

Under the launch-review skill in the product-legal plugin of Anthropic's claude-for-legal repository, it is not. Platform rules cited without fetching the live page get the tag `[platform policy — verify against live docs]`. The skill lists Apple App Store Review Guidelines, Google Play policies, Meta / Snap / TikTok creator rules, ESRB / PEGI descriptors, card-network rules and app-store in-app-purchase policies.

The skill forbids the `[settled]` tag, which marks stable legal references, for any platform policy. Its reason is that these policies change without notice and the model's snapshot is almost always stale. Because her launch hinges on a platform rule, the skill tells Claude to fetch the current policy page in-session before relying on it.